**We're adding a second install of our Claude Enterprise MCP tunnel stack. Do we create another tunnel? And can I look up the connect token later?**

Don't create a new tunnel. For another install of an existing tunnel, the Owner opens that tunnel's page in claude.ai and creates a new connect token named for this install.

Under **Connect tokens**, click **Create connect token**, enter a name, and select a lifetime under **Expires in**. The token is shown only once, so copy it right then, and record when it expires so that you can track the date.

Guard it closely: any tunnel client that connects with a connect token can receive any request for the tunnel. The Owner should send it to the engineer through the organization's secrets manager.